**Q: Kotlin MCP server. Where should logs go?**

Send them to stderr or to files, through a logging library. That is the recommended practice for a Model Context Protocol (MCP) server written in Kotlin.

The destination matters most on the STDIO transport. A STDIO-based server that writes to standard output (stdout) corrupts its JSON-RPC messages and breaks, which rules out `println()`, since it writes to stdout by default. A library that targets stderr or a file leaves stdout untouched. HTTP-based servers have more freedom: standard output logging is fine for them because it doesn't interfere with HTTP responses.